Host architecture decides one segment of the mail test command for self-hosted Claude Managed Agents on Docker Compose. Running on Arm? The directory that holds the `cma-server` binary is `linux_arm64`, and the test email goes out like this, with your recipient's address after `-to`:

```bash
docker compose exec cma-server /opt/cma-server/bin/linux_arm64/cma-server check-mail \
  -config /etc/cma-server/config.yaml -to user@example.com
```

The standard form of the command has `linux_amd64` in that position, which gives `/opt/cma-server/bin/linux_amd64/cma-server` as the full path. The rest of the command doesn't change.